**Why repeat Claude Agent SDK calls cost less for the same prefix**

An agent that sends an unchanged system prompt and unchanged tool schemas on each call is charged a lower input token cost for that leading portion from the second call onward. The developer sets no option to get this in the Claude Agent SDK, because the first call is what populates the cache. The feature responsible is the SDK's automatic prompt caching.